**Are repository entries stable enough to use as keys in my database?**

*My plan is to key rows on the `owner/repo` strings that the Claude Tag API gives me for a Bundle. I figure they stay as originally entered.*

They don't stay fixed. Get Bundle Repositories, part of the beta Claude Tag API for Claude Enterprise organizations, reports each entry under the name that GitHub has when you make the request. If someone renames `acme/api` to `acme/api-v1` on GitHub, a later read shows `acme/api-v1`. Renaming the GitHub organization changes the entries as well.

This holds for both the write access list (`repositories`) and the read-only list (`read_only_repositories`). Two reads can therefore return different strings for the same repository, and a key built from the name can stop matching.